Glue code is piling up at a video-game localization shop. A hand-written dispatcher passes dialogue to one assistant, item descriptions to another, and hard idioms to a third for a second opinion. The developer would prefer that the lead assistant do the delegating.

Claude Managed Agents (beta) covers this with the `multiagent` field of an agent, the reusable configuration that sessions run from. The field lets the agent hand work to other agents in two ways: as subagents or in dynamic workflows. It also lets the agent optionally consult an advisor model, which matches the second-opinion step.

One default deserves attention. With the `multiagent_20261001` type, dynamic workflows are on unless the developer disables them. A shop that wants subagents only must turn dynamic workflows off explicitly. When an agent is created without the field, the response shows `"multiagent": null`.